The head of research technology at an asset manager is asked whether Claude can connect to the data vendors the firm uses, including FactSet and PitchBook, and whether that would replace the vendor contracts.

The financial analysis core plugin, part of Anthropic's financial services plugins for Claude, includes MCP connectors, which link Claude to third-party financial data providers. The providers include Daloopa, Morningstar, S&P Global, FactSet, Moody's, MT Newswires, Aiera, LSEG, PitchBook, Chronograph and Egnyte. Her team adds the financial analysis plugin from the Plugins page and connects the connectors when asked.

She should not assume that data access comes with the plugin. Access to these connectors may require a separate subscription or API key from the respective provider, and the data provider is the one to contact for details.